Three evenings went into hand-editing project files for a bakery's order assistant, a small C# program meant to turn scribbled catering requests into tidy lists with Claude. The baker's son, who writes the code, keeps wondering which library file to download and where to put it.

Nothing needs downloading by hand. Anthropic's official C# SDK for the Claude API is a package named `Anthropic`, and the standard project setup takes four steps:

```bash
dotnet new console
dotnet add package Anthropic
# edit Program.cs
dotnet run
```

Together these steps supply the two things he was assembling manually: the `.csproj` project file and its reference to the `Anthropic` package. His own code goes into `Program.cs` as `using` statements followed by top-level statements, meaning statements written directly in the file with no enclosing class. After each edit, `dotnet run` builds and runs the assistant.